**Client-side or server-side tools when agents watch a clock**

This guide applies to the Python agent team in the Claude Cookbook recipe "Multi-agent teams under latency pressure and budgets", which shows each agent a shared elapsed-time line such as `[elapsed 252s]`, or `[elapsed 252s / 600s]` when a latency budget is set. The recipe defaults to `claude-fable-5-1`, and the approach has not been fully tested on Claude Opus 5 and earlier models.

*When the clock can update.* The harness, the code that makes the Messages API calls, adds the line with a function named `stamp_elapsed` right before every call. On the first turn the line follows the task prompt. On later turns it goes at the end of the last tool result, beside any messages from other agents. Stamping at send time means that waiting on a helper or a slow tool is counted.

*When it cannot.* Nothing can be injected while a response is being sampled on the server, and that includes any server-side tools running there. Until the call returns, the agent relies on the last clock line it saw.

*What follows for tool choice.*

- If an agent should see current time throughout its work, route that work through client-side tools. Each such call returns control to the harness, and the next request carries a new line.
- If much of the work runs in server-side tools, expect the agent's reading to be less current.

*Where client-side task tools go.* Put their definitions in `TASK_TOOLS`, which all agents receive, and their implementations in `make_task_handlers(hub)`, which is built anew per run and maps each tool name to an `async fn(agent, input) -> str`. Both begin empty, leaving the team with the model's own knowledge until you add tools.